A graduate student asks Claude Code to speed up one function in her data analysis script and sees it begin rewriting the file loader instead. Her habit has been to let the run finish and then revert the files by hand, which spends tokens on work she throws away.

Claude Code lets her correct course early. Pressing Escape once stops Claude immediately. To go back as well as stop, she can run this command:

```text
/rewind
```

Double-tapping Escape does the same job. Either one restores both the conversation and the code to a previous checkpoint. From that checkpoint she can give a more specific request that names the function and the file, so no further tokens go down the wrong path.